Before Thursday's review with the trustee of a family trust, an advisor has to explain the portion of the trust's money held outside ordinary stocks and bonds. Those positions are recorded on separate platforms, and she needs one document to bring into the room.

The `alts-brief` skill in Claude for Financial Advisors, a plugin for Claude Cowork, does this job. "Alts" is short for alternative investments. The skill prepares a meeting-ready alternative-investments brief ahead of a review, and it works for a client, a household, an IRA, a trust, or a named account. It pulls the alts book, meaning the set of alternative holdings, from the alts platforms: iCapital, Addepar and CAIS. Claude gathers and presents the information, and the advisor makes any recommendation to the trustee herself.